Six months ago, a language-learning app's team spent an afternoon trying to make its Claude-powered vocabulary quiz do unrelated jobs. It held up, and nobody wrote anything down. Now the developer is switching to a different Claude model, rewording the prompt and adding photo uploads, and wonders whether the old session still counts.

The quiz is meant to be a non-promptable offering, which depends on limits that the product enforces. The Claude Platform guardrail here is to test the limit: try to break it before launch, and try again when the model, the prompt, or a feature changes. Keep a record of the results.

This release includes all three kinds of change, and any one of them calls for a fresh test. The developer should attempt to break the quiz's limit on the new setup and save the results this time.